`client.beta.organization.external_storage.list` belongs to the beta namespace of Anthropic's Python SDK and returns External Storage, the Admin API's term for buckets registered for Enterprise Frontier Safeguards (EFS). Its `user_profile_ids` argument filters by customer and accepts up to 10 IDs. The returned object works in a `for` loop, and `storage.id` on each item is that item's ID.

```python
client = anthropic.Anthropic()

storages = client.beta.organization.external_storage.list(
    user_profile_ids=["uprof_011CZkZCu8hGbp5mYRQgUmz9"],
)

for storage in storages:
    print(storage.id)
```